**One helper for a dozen repositories**

Rafael freelances for several clients and moves between twelve repositories. In each one he asks Claude Code for the same thing, a summary of his uncommitted changes with risks flagged, and he doesn't want to copy the instructions into every project.

A personal skill fits. A skill is a folder holding a `SKILL.md` file of instructions, and one saved in the personal skills folder, `~/.claude/skills/`, is available across all his projects. He creates the directory:

```bash
mkdir -p ~/.claude/skills/summarize-changes
```

Then he saves his frontmatter and instructions as `~/.claude/skills/summarize-changes/SKILL.md`. The directory name becomes the command, so `/summarize-changes` works in any of the repositories. Personal skills load in all projects on that machine, but not in Cowork or cloud sessions.